A developer maintains her company's plugin collection in a git repository, pinned to one commit so that nothing shifts. After a Claude Desktop update, one plugin is missing from users' apps. That plugin's folder is a git submodule.

The cause lies in how git entries in `allowedPluginMarketplaces` work. In third-party (3P) deployments, Claude Desktop v18.19841.1 (2026-12-01) changed them so that the app copies files behind symbolic links, and the update fetched these marketplaces again, even at a pinned commit. A plugin whose folder or manifest is a submodule, or a link that the app can't copy, is left out.

She fixes it in two steps. First she puts real files in place of the submodule, and then she updates the pin.